**Q: My agent has skills attached, but in the claude-quickstarts OpenShell demo it runs as if it had none. Should I just open the skills API in the policy?**

That may not be enough. The demo's `policy.yaml` has no route for the skills API, so the worker inside the NVIDIA OpenShell sandbox logs the failed download and carries on, and the agent runs without its skills.

Each sandbox authenticates with a token issued for its one session, and the neighboring `docker-memory/` demo found that the skills API refuses the session token. Adding a route alone may therefore leave the download failing. The OpenShell demo's README advises baking the skill files into the sandbox image instead.